**The cwc-long-running-agents config already commits when a session ends. Claude is still expected to make its own commits along the way, isn't it?**

Yes. In the Claude Code config of Anthropic's anthropics/cwc-long-running-agents repository, the `Stop` hook commits tracked changes at session end; the README lists `.claude/hooks/commit-on-stop.sh` as the script that commits at the end of every session. The project's CLAUDE.md, under "Commit often", still gives Claude two jobs of its own. Claude is to `git add` new files, and it is to commit at meaningful checkpoints with descriptive messages. The hook covers tracked changes at the end, and Claude's own commits cover the checkpoints during the session.